Keeping payloads small in a conversation with Claude that gathers more and more images comes down to what the resent history contains. With base64 it contains each image's full bytes; with references to earlier uploads, the payload remains small whether the history holds three images or many more. Those references are the `file_id` values issued by the Files API, the better choice for multi-turn and agentic work. The exception is a deployment on Amazon Bedrock or Claude Models on Google Cloud (Google managed), where images can be sent only as base64.